A construction project coordinator has two computed columns in Notion: one gathers values from linked tasks, and the other calculates a remaining budget. He wants to filter on both and finds that a plain comparison is not among the listed options.

The Notion API reference in the notion-api skill of Anthropic's claude-tag-plugins repository handles these by nesting. A `rollup` property, shaped `{rollup: {type, number|date|array, function}}`, is filtered with `number`, `date`, `any`, `every` or `none`, and the target type's condition is nested inside. A `formula` property, shaped `{formula: {type, string|number|boolean|date}}`, is filtered with `string`, `number`, `checkbox` or `date`, with the matching condition nested inside.

For an overspent budget he nests `less_than` under `number`. The formula's filter list says `checkbox` although its value shape says `boolean`. The separate `verification` property is read-only.